Claude Tag handles two kinds of questions in Slack that each depend on a connection, an external service an admin has connected for the channel. For policy and runbook questions, Claude gives the answer along with its source, which needs a docs connection like Google Drive, Notion, or Confluence. For data questions, Claude turns a plain-language request into a warehouse query and a chart, which needs a data warehouse connection. Claude Tag is included in Team and Enterprise plans.